**Q: Setting up bookmarks for a new hire on our Claude API project. Which general pages handle cost, model naming and shutdown timing?**

Three pages do, and all of them are under platform.claude.com/docs/en/about-claude/.

1. **Pricing** answers cost questions with the full price list, batch discounts and prompt caching rates included: https://platform.claude.com/docs/en/about-claude/pricing
2. **Model IDs and versioning** explains how model IDs, aliases and pinned snapshots work: https://platform.claude.com/docs/en/about-claude/models/model-ids-and-versions
3. **Model deprecations** gives lifecycle status and retirement commitments for every Claude model: https://platform.claude.com/docs/en/about-claude/model-deprecations

Copy the second URL carefully, since it has an extra `models/` segment that the other two lack. These pages are general Claude Platform references, unlike model-specific documents such as the Claude Opus 5.5 system card.